An Owner about to work on the company's AI security server can first halt the checks that Inference hooks (Claude Enterprise) send to it. The stop is not instant: allow about a minute for all checks to end, and expect requests that were already in flight to finish under the old setting. Nothing restarts enforcement afterward except a person, because automatic recovery handles circuit breaker trips only. The control for both pausing and resuming is **Enforce verdicts**, on the Inference hooks settings page in claude.ai.